**Treating `updated_at` as "row last modified"**

*In most APIs any change bumps that column. Same for remote sessions?*

No. On the Claude Enterprise Compliance API remote session list, `updated_at` marks a session's latest transcript activity. A status change or a deletion leaves it untouched, so an `order_by=updated_at` poll reports neither, and it can miss tag changes too.

There is also a silent failure case: rarely, a session's activity time is recorded late or not at all, and the poll skips that activity without any error. Cover this by listing every session in the default order from time to time. Fetching a transcript from `GET /v1/compliance/apps/sessions/remote/{session_id}/messages` doesn't depend on the recorded activity time.